**Sensitive span attributes became opt-in in Claude Code beta tracing**

Sensitive span attributes stopped appearing in Claude Code's beta tracing output without an opt-in as of April 10, 2026. Version 2.1.101 achieved this by making beta tracing respect three variables. Their names were `OTEL_LOG_USER_PROMPTS`, `OTEL_LOG_TOOL_DETAILS`, and `OTEL_LOG_TOOL_CONTENT`, and tracing honored all three from that release.